GitHub's Dependabot, secret scanning and CodeQL are free for public repositories, according to Anthropic's article "Preparing your security program for AI-accelerated offense." Anthropic says they "catch a meaningful share of what enterprise tools catch" and that enabling them takes minutes. It cites the three tools in its advice that those without a security team should enable the free security tooling on their code host.